A weather-alerts service keeps its Claude workspace data in a Google Cloud Storage bucket that it owns. An administrator tidying up the project wants all buckets to share one default encryption key, and asks the developer whether this bucket can join the rest. It already serves one workspace, and a second is planned.

The default key should be left alone. With customer-owned storage for Enterprise Frontier Safeguards, in beta on Claude Platform, the setup file sets the default key of a Google Cloud Storage bucket. Anthropic compares that key each time the bucket is attached to a workspace, checking that it is the one the bucket had when it was activated.

If the administrator made the change, attaching the second workspace through the Admin API would return a 400 error. A team that does want another key should contact its Anthropic account team first.